Two questions matter when an enterprise ships an Agent Skill: does the content match what was reviewed, and can its origin be established? Each has its own control. For the first, compute checksums of reviewed Skills and verify them at deployment time. For the second, use signed commits in the Skill repository to ensure provenance. Together these practices make up integrity verification, one part of the versioning strategy for Agent Skills on Claude Platform.